A game designer with a premium seat on a Claude Team plan wants to spend his entire weekly allowance on Fable 5.2 while writing branching dialogue. His idea is to trigger one of his launch resets on Monday morning, before doing any work, hoping it lifts the ceiling.

A Fable limit reset doesn't work that way. These resets, given to eligible plans for the Claude Fable 5.2 launch on November 9, 2026, leave usage limits the same size, including the cap of 50% of weekly usage limits on Fable models. A reset restores usage that has already been spent: Fable usage on the weekly limit, plus the five-hour window if the account has one. He keeps working within his existing limits, and gets more use out of them before they next reset.

With nothing spent yet, there would be nothing to restore, and a used reset can't be undone.